**I only want the bottom line. How does a `modernize-status` report end?**

It ends with a three-line verdict. In Anthropic's Code Modernization plugin, the `modernize-status` command closes with these lines:

- **Where you are** gives the furthest completed stage and how much it covers, for example "mapped 100%, 2 of 14 modules transformed, 1 proven".
- **What is stale** names the out-of-date artifacts, or says "nothing".
- **Next command** gives the single most useful next step as the exact command line to paste, with a one-line reason.

The report offers one recommended command, not a list of options.